Two days are blocked out on the sprint board of a podcast hosting company for "move Claude's sandbox to the newer release and rewrite the result parser." The service has Claude compute listener retention curves, and the engineer assigned to the ticket expects the output format to change.

That estimate is too large. The service uses the Claude API's code execution tool at version `code_execution_20250825`, and switching among the three current versions (`code_execution_20250825`, `code_execution_20260120`, `code_execution_20260521`) means editing the `type` string in the tool definition. All three return the same documented response blocks, so the parser stays as it is.

```python
import anthropic

client = anthropic.Anthropic()

response = client.messages.create(
    model="claude-opus-5-6",
    max_tokens=4096,
    messages=[{"role": "user", "content": "Compute the median of 12, 31, 44, 58, 60"}],
    tools=[{"type": "code_execution_20260521", "name": "code_execution"}],
)
```

Leaving the legacy `code_execution_20250522` version is a different case, because the response block types do change there.